**So far I've been asking my Claude Managed Agent to paste its results into chat messages and scraping the text back out. It works, but it's ugly. Is there a proper way to get actual files out of a session?**

Yes. Have the agent write its results to `/mnt/session/outputs/`. Files written to that directory during a Managed Agents session can be retrieved afterwards through the Files API in two steps: list the session's files, then download the ones you want. In the TypeScript SDK both calls are under `client.beta.files`:

```typescript
const files = await client.beta.files.list({
  scope_id: session.id,
  betas: ["managed-agents-2026-04-01"],
});
for (const f of files.data) {
  if (!f.downloadable) continue;
  const resp = await client.beta.files.download(f.id);
}
```

The `downloadable` check skips files you mounted yourself. Outputs appear in the list about 1-3 seconds after `session.status_idle`, so retry once or twice on an empty result.